A startup founder who still writes code wants less busywork. Obsolete items linger in her assistant's task list, she pastes every pull request link into the team chat by hand, and a teammate asks whether everyone can use the copy command.

Claude Code 2.1.20 touched each of these. It added the ability to delete tasks via the `TaskUpdate` tool, so outdated tasks can be removed. It changed the `/copy` command to be available to all users, which answers the teammate's question.

The release also changed the `/commit-push-pr` skill to automatically post PR URLs to Slack channels. That behavior has a condition: it applies when configured via MCP tools. Once that configuration is in place, running `/commit-push-pr` posts the pull request's URL to Slack for her.